What Claude does while a Slack guest is in a channel is a Claude Tag setting that a workspace can store. The choice is expressed through one of the nested attributes `allow`, `channel_only` or `restrict`, and a null value clears it, although the API can refuse to clear it. In the Anthropic Terraform provider, the attribute that holds this choice is `guest_policy`, inside the `settings` of the `anthropic_beta_claude_tag_slack_workspace` resource.